# Pull request: move web tool settings out of the request builder

**What changes.** Our request builder attached domain filters to every Messages API call that used the web search and web fetch server tools. On Claude Managed Agents those settings are defined once, on the agent, so this change deletes the per-request code and adds one toolset definition:

```json
{
  "type": "agent_toolset_20260401",
  "default_config": { "permission_policy": { "type": "auto" } },
  "configs": [
    {
      "type": "web_search",
      "name": "web_search",
      "enabled": true,
      "user_location": { "type": "approximate", "country": "US" }
    },
    {
      "type": "web_fetch",
      "name": "web_fetch",
      "enabled": true,
      "allowed_domains": ["arxiv.org", "example.com"]
    }
  ]
}
```

**Kept.** The names `allowed_domains` and `blocked_domains` are the same in both products.

**Removed.** The Managed Agents web tools have no `max_uses`, `citations` or `cache_control`, so those fields are gone. Paths were stripped from the fetch entries, since `web_fetch` domains cannot carry one.

**List size.** Managed Agents accepts between 1 and 64 domains per list, each of 1 to 255 characters, and refuses a list that repeats a domain. The builder now removes duplicates.

**Unrestricted search.** Our template wrote `"blocked_domains": []` when nothing was blocked. Managed Agents rejects an empty list. The `web_search` entry above omits the field instead; sending `null` would equally mean "no restriction".

**For reviewers.** A well-formed list can still fail at agent create or update for reasons that depend on the provider: a domain that Anthropic's crawler may not access, an invalid IANA `timezone`, or an unsupported `user_location.country`. The country error message ends with `not a country the search provider supports`. The deploy script now prints the error message in full.